A warehouse inventory agent sends the same dozen function descriptions with every request, and its developer assumes that each one needs a separate marker to avoid being reprocessed. One is enough. In Claude prompt caching on the Messages API, `cache_control` on the last tool definition in the `tools` array caches every tool definition, since that tool and all those before it form a single prefix. This JSON fragment caches both tools shown:

```json
"tools": [
  {
    "name": "search_items",
    "description": "Search inventory",
    "input_schema": {"type": "object", "properties": {"query": {"type": "string"}}, "required": ["query"]}
  },
  {
    "name": "get_item",
    "description": "Retrieve an item by ID",
    "input_schema": {"type": "object", "properties": {"item_id": {"type": "string"}}, "required": ["item_id"]},
    "cache_control": {"type": "ephemeral"}
  }
]
```

The first request reports the tool tokens under `cache_creation_input_tokens`. Later requests within the cache lifetime report them under `cache_read_input_tokens`.